Printing Claude's reply to the terminal as it streams takes two checks per event in the Claude API TypeScript SDK. First confirm that the event is a `content_block_delta`, then confirm that its delta is a `text_delta`. When both conditions hold, pass `event.delta.text` to `process.stdout.write`.

```typescript
const stream = client.messages.stream({
  model: "claude-opus-5-6",
  max_tokens: 64000,
  messages: [{ role: "user", content: "Write a story" }],
});

for await (const event of stream) {
  if (event.type === "content_block_delta" && event.delta.type === "text_delta") {
    process.stdout.write(event.delta.text);
  }
}
```